`/author-commerce-evals` is one of the four commands in commerce-builder, the Claude Code plugin in Anthropic's GitHub repository anthropics/commerce-agents. It builds an eval suite for a shopping agent or a merchant agent, made of three parts: a runner, the first ten cases written against the user's own catalog, and a replay gate for CI. The command is meant for an agent that has a working flow and no measurements. It supplies the order of work, and it relies on the commerce-evals skill for the case shape, the scorer kinds and the run pattern.